**Claude availability in the Caucasus and Central Asia**

Claude is accessible in eight countries across the Caucasus and Central Asia: Armenia, Azerbaijan, Georgia, Kazakhstan, Kyrgyzstan, Tajikistan, Turkmenistan and Uzbekistan. Anthropic includes all of them on the list of supported locations, meaning places where Claude can be accessed, that appears in the Claude Help Center.